**Q: I have a folder of help articles and want Claude to cite from any of them in one request. Where do the documents and the question go?**

The Claude Cookbook's citations example (published March 14, 2024) uses two user messages in the Python SDK's `client.messages.create`. The first message's content is the list of document blocks, the second holds the question as a text block, and a system prompt describes the support-bot role. A shortened version:

```python
import anthropic

client = anthropic.Anthropic(api_key=ANTHROPIC_API_KEY)

response = client.messages.create(
    model="claude-sonnet-5-5",
    max_tokens=2048,
    system="You are a customer support bot working for PetWorld.",
    messages=[
        {"role": "user", "content": documents},
        {
            "role": "user",
            "content": [{"type": "text", "text": f"Here is the user's question: {QUESTION}"}],
        },
    ],
)
```

Here `ANTHROPIC_API_KEY` is your key, `QUESTION` is the user's question, and `documents` is a list of document blocks, each with `"citations": {"enabled": True}`.